Only 3-5 core multiples that matter for the industry belong in a peer valuation table; including every possible metric is discouraged. Extras depend on purpose: capital structure analysis calls for Debt/Equity, operational efficiency for Asset Turnover (Revenue/Assets), trend analysis for Revenue/EBITDA compound annual growth rate (CAGR), profitability comparison for return on equity or assets (ROE/ROA), asset-heavy businesses for Price/Book, growth companies for the PEG Ratio (P/E divided by growth rate), and cash-focused work for free cash flow (FCF) Yield. The guidance belongs to the comps-analysis skill in Anthropic's financial-services GitHub repository, within the market-researcher plugin.